**Creating the runner takes one variable, not two**

Habit made the developer of a hot-air balloon tour app write `runner, err :=` when connecting a finished weather tool to Claude, since the step that built the tool had returned an error too. That form does not match this constructor.

The Anthropic Go SDK's tool runner, a beta feature that handles the tool use loop automatically, is created from the client's beta namespace with `client.Beta.Messages.NewToolRunner`. It takes a slice of tools and the parameters, and returns only the runner. The loop runs afterward through a call such as `RunToCompletion`, which does return an error:

```go
runner := client.Beta.Messages.NewToolRunner(
    []anthropic.BetaTool{weatherTool},
    anthropic.BetaToolRunnerParams{BetaMessageNewParams: params, MaxIterations: 5},
)
message, err := runner.RunToCompletion(ctx)
```

In this snippet, `weatherTool` is the tool built earlier, and `params` is an `anthropic.BetaMessageNewParams` value holding the model, token limit and messages.